A coffee roaster's batch-log server speaks MCP (Model Context Protocol) and has only an internal address. To let Claude use it, the developer exports a copy of the logs to a public host every night, so Claude's answers always lag a day behind.

MCP tunnels on Claude Platform fit this case. A tunnel carries MCP requests from Anthropic to MCP servers inside a private network, and it does so over a connection that the roaster's own network opens. The batch-log server can stay where it is, and no inbound port is opened.

The feature is in research preview, so the first step is to request access at https://claude.com/form/mcp-tunnels. If the roaster meant to use Claude Enterprise, it should follow the separate documentation for MCP tunnels in Claude Enterprise instead.